Beatriz staffs an IT help desk, and developers keep reporting that the protection around Claude Code's shell commands won't start or has switched off. They mean Bash sandboxing, which limits where Claude's commands can write and which websites or servers they can reach. She sorts the tickets by what each developer sees:

- `Sandboxing needs WSL2` or `Sandboxing requires WSL2`: the developer moves to WSL2.
- `Sandboxing is disabled for the rest of this session`: the developer restarts Claude Code.
- `/sandbox` shows only the **Dependencies** tab, or `/status` lists `Sandbox not running`: the developer fixes the reason first and then restarts.

The order matters in the last case, where the restart follows the fix. For the disabled-session message, restarting Claude Code is itself the fix.